**Why spawned helpers cannot manage other helpers**

Helpers created by the lead in the Claude Cookbook's async subagents pattern can sleep and exchange messages, but they have no `create_subagents`, `get_status` or `kill_subagents`. The limit comes from the arguments of their agent loop, `run_agent`, in this Anthropic Python SDK recipe:

```python
tools=[SLEEP, *BASE_TOOLS],
extra_dispatch={"sleep": dispatch_sleep},
```

`BASE_TOOLS` is the pair `send_message` and `wait_for_message`, `SLEEP` is the demo's `sleep` tool, and `extra_dispatch` routes that tool to its handler. Every such loop is started with `asyncio.create_task(run_agent(...))` under a sequential name (helper1, helper2, ...) issued by the message hub's `hub.new_name()`, and the task is saved in the `helpers` dict.